The chime in Felix's Claude Code mod is too loud and its notes tumble out too fast. He composes as a hobby and wants to tune the sound that his theme plays in the Desktop app's Code tab.

Each sound that a mod passes in `sound` to `$.theme.set` is built from layers, and four layer fields shape what he hears:

- `gain` is how loud the layer is, from 0 to 1.
- `step` is the seconds from one note to the next.
- `drone: true` makes the layer play without a break.
- `scatter` makes the layer play now and then.

Starting from these two layers, Felix lowers `gain` and raises `step` on the bell:

```javascript
{ wave: 'bell', notes: ['C5', 'E5', 'G5'], step: 0.15, gain: 0.3 }
{ wave: 'brown', drone: true, gain: 0.2 }
```

`ThemeSound` in the types for his build gives the ranges. Theme sound requires Claude Code v2.1.329 or later.